Rosa runs the help desk at a furniture retailer. Customers complain that her current chatbot sounds stiff, and it can only paste links to articles, so a person still has to open the order system and fix things. She wants to know what Anthropic offers for this.

Anthropic's customer support solutions page on claude.com opens with the headline "Build AI support agents with a more human touch." Its claim is that Claude, with enhanced reasoning and a human-like tone, uses a company's internal knowledge to take relevant action across systems and tools. That covers both of Rosa's complaints: how the agent sounds, and whether it acts or only answers. The page also says that Claude listens carefully, follows instructions precisely, and thinks through complex problems. Rosa can proceed from the page through either of two buttons, "Start building" or "Contact sales."